**Pointing at the page instead of describing where it is**

Reviewing a proposal that Claude drafted in Word, a consultant keeps typing directions like "the table near the bottom of the fourth page." She would rather point.

She can, if her organization deploys Claude Desktop with its own model provider and has turned on the project coordinator. In a Cowork project, she can then comment on a page of a PDF, Word document or PowerPoint presentation that Claude made in a thread. She opens the file, clicks the page where she wants a change, and describes the change. A Word document opens as its text, so she selects **Layout** first.

If the organization uses its own model provider but hasn't turned on the project coordinator, **Files** in a project on her computer shows the pages of Word, Excel and PowerPoint files once Claude's workspace is set up there.